Parents use a school district's chat to ask about bus routes. Claude requests a lookup, the backend finds the route sheets, and the developer is unsure what the follow-up request should contain: just the sheets, or the whole exchange?

The Claude Messages API needs the running conversation in order: the user's question, Claude's assistant turn (`response.content`), and then a user message holding a `tool_result` whose content is the `search_result` blocks. In the Python SDK, `messages` already holds the question, `tool_use` is Claude's tool request, and `tool_result` is the list of blocks with citations enabled:

```python
from anthropic.types import ToolResultBlockParam

messages.append({"role": "assistant", "content": response.content})
messages.append(
    {
        "role": "user",
        "content": [
            ToolResultBlockParam(
                type="tool_result",
                tool_use_id=tool_use.id,
                content=tool_result,
            )
        ],
    }
)

final_response = client.messages.create(
    model="claude-opus-5",
    max_tokens=1024,
    messages=messages,
)
```

This second call produces the final answer, with citations to the route sheets.